Wei runs a tutoring service whose agent keeps notes on each course in a memory store. He uses dreaming through the Anthropic CLI (`ant`), creating a dream that takes one of these stores as its input. For courses in progress he wants the results written back to the existing store, while for experiments he wants the original left alone so that he can compare the two.

The `output_behavior` setting on dream creation makes that choice. Version 1.23.0 of `ant`, released on 2026-08-13, added it with two possibilities: create a new memory store, or update the input store in place. Wei chooses the in-place update for live courses and a new store for experiments. Support for dreaming arrived earlier, in version 1.17.0 (2026-07-10), but `output_behavior` requires 1.23.0 or later.